A school district's technology coordinator reads a hospital administrator's notes on turning on HIPAA in Claude. She follows them in her own Claude for Teachers organization, opens Organization settings > Data and privacy, and finds no such option.

Nothing is broken. HIPAA configuration isn't available for Claude for Teachers school and district organizations, so no HIPAA option appears on that page. These organizations handle student data under different terms: the K-12 Terms of Service and the K-12 Data Processing Agreement, with FERPA-configured protections. The hospital's steps belong to the HIPAA-ready offering for Claude Enterprise plans. To understand how her district's student data is handled, the coordinator should read "Claude for Teachers: your data and our terms."